**My AWS setup lives in `~/.aws`, with a `credential_process` entry on one profile. Is that usable for signing requests to Claude Platform on AWS?**

The AWS default credential provider chain includes it. For SigV4 signing on Claude Platform on AWS, you configure AWS credentials with a method that the SDK supports. The chain's environment and file sources are:

* The environment variables `AWS_ACCESS_KEY_ID`, `AWS_SECRET_ACCESS_KEY` and `AWS_SESSION_TOKEN`
* The shared credentials file, `~/.aws/credentials`
* The shared config file, `~/.aws/config`, including SSO and `credential_process`

Your `credential_process` entry belongs to the third item, as would an SSO configuration in that file. The chain also has web identity, ECS and EC2 metadata sources.